Much code that sits early in a program, reachable before authentication, victim interaction or a protocol state transition, is actually used and must stay where it is. It cannot be moved, only audited, so the useful thing to know is where auditing should begin. For that reason the Claude Security plugin's attack-surface-analysis skill has a stage whose output is a ranked inventory and findings with proven traces, and not gates or patches. That stage is the Early Reachability Audit.